A developer at a wedding-photography marketplace likes explicit configuration and plans to spell out every default for self-hosted Claude Managed Agents, including the switch for automated session reviews. That switch is `risk_detection.serve`, which decides whether the server offers risk detection, the feature that flags risky agent sessions. Spelling it out changes behavior.

With the key unset, risk detection is on if the server can run it. With `false`, it's off. With `serve: true` written by hand, the server doesn't start in any of these cases:

- `retention_age` is under `672h`.
- The file has a `mail` section in which only one of `mail.username` and the password is set.
- The server is set up for several tenants.

The developer can leave the key out, or check all three conditions before writing `true` and applying the change.